**Different spending limits for each analyst**

At a satellite imagery company, the in-house model gateway gives every analyst a personal allowance. The crop-mapping agent runs on a self-hosted Claude Managed Agents server, and because the company already uses Microsoft Entra ID, the developer plans to choose `azure` for `inference.credentials.supplier`.

That choice can't work here. The `azure` supplier's token is issued to the server's own Azure identity. It names that identity and no person, so the gateway couldn't tell one analyst from another.

The supplier for this need is `oauth_exchange`. The server calls an HTTP callback that the developer builds and passes it the `principal`, meaning the caller that created the session:

```json
"principal": {
  "issuer": "https://login.example.com/oauth2/default",
  "subject": "00u1a2b3c4d5e6f7g8h9"
}
```

With that information, the callback can sign an assertion for the analyst, which the server exchanges for the token that it sends to the gateway.